**Approving a Claude Code prompt from another terminal**

Seeing a permission dialog close from outside the session confirms that a channel's permission relay works. With Claude Code in manual mode and running the sample channel server `webhook.ts`, watch its output in one terminal:

```bash
curl -N localhost:8788/events
```

From another terminal, send a request, then approve with the ID shown in the stream:

```bash
curl -d "list the files in this directory" -H "X-Sender: dev" localhost:8788
curl -d "yes <id>" -H "X-Sender: dev" localhost:8788
```

The approval dismisses the local dialog and lets the `reply` tool execute, after which Claude's response appears on `/events`. Channels are research preview MCP servers that Team and Enterprise organizations must turn on explicitly.